A release manager at a game studio has just modified one of the studio's saved agents and now asks which version of it another agent's workflow runs are set to use. The answer can be read with the `anthropic_beta_agents` data source of the Anthropic Terraform provider, which is public beta software.

Each agent in the `items` list can carry `items.multiagent.multiagent_20261001.workflows.enabled.predefined_agents`. This is a list of predefined agents, meaning saved agents that a workflow run's plan can use, each resolved to a specific version. Every entry in the list has two read-only fields: `id`, a String, and `version`, a Number.

```hcl
data "anthropic_beta_agents" "all" {}

output "multiagent" {
  value = data.anthropic_beta_agents.all.items[*].multiagent
}
```

The manager finds the entry with the matching `id` and compares its `version` with that agent's own `version` in `items`, which starts at 1 and increments when the agent is modified.